**Can Claude actually make me a slide deck, or does it just write the bullet points for me to paste somewhere else?**

It makes the deck itself. With Claude Slides, you ask for a deck in any conversation with Claude, and the finished slides open beside that conversation. From there you can edit the slides, present them and download them, so nothing has to be pasted into another program first. The request works wherever you talk to Claude: on the web, in the desktop app, in the mobile app, or in Claude Code. You do not need to switch to a special mode. Describe the presentation you want in the conversation you already have open.